**Q: I assume Claude only has to check the voice profile once, when it writes the first caption of a batch in social-content-engine. Is that how it works?**

No. The social-content-engine skill in Anthropic's small-business plugin tells Claude to read `../../../shared/voice-profile.md` before writing any captions, and then to anchor on the profile's never-dos before each caption, not just the first one. The voice profile is the shared file describing how the owner writes, and its never-dos are the things the owner's copy should avoid. When no profile exists yet, Claude is to build one from the owner's own posts and confirm it with the owner before drafting captions at volume.